**Writing tests for the web search cap: one failure shape or two?**

*Our service calls Claude's web search tool both directly and with dynamic filtering. What should my tests assert when `max_uses` runs out?*

Two shapes, depending on where the extra call comes from. `max_uses` is the Messages API setting that limits the number of searches in a turn.

- **Direct call:** when Claude calls web search itself more times than allowed, the `web_search_tool_result` block is an error with the code `max_uses_exceeded`.
- **Call from code execution:** with dynamic filtering, available on `web_search_20260209` and later, Claude searches from inside code that filters the results. Going over the limit there makes the code execution run end with an error.

Write one test that looks for `max_uses_exceeded` and another that checks for a failed code execution run.